To send the Claude apps gateway's model requests to a URL other than a provider's default endpoint, an operator configures the upstream itself. Environment variables don't do it: with `ANTHROPIC_VERTEX_BASE_URL`, `ANTHROPIC_FOUNDRY_BASE_URL`, or `ANTHROPIC_BEDROCK_BASE_URL` set, the gateway only logs a warning that it doesn't read the variable, and upstreams lacking their own URL keep using the default. Delete the variable if its URL isn't wanted. If it is, paste the URL into every upstream named in the warning, under the `base_url` key.